Solar installers keep each job's details in a spreadsheet, and their project app has Claude transfer 50 values into a utility's PDF hookup form. Writing straight into the PDF leaves no point at which to catch a mistake.

An Agent Skill, which bundles `SKILL.md` instructions with scripts, can insert that checkpoint using the plan-validate-execute pattern. The workflow runs analyze → create plan file → validate plan → execute → verify, and the plan is an intermediate file named `changes.json`.

Claude analyzes the form, then writes the intended updates to `changes.json`. A validation script checks that file before anything is applied. Without this step, Claude might reference non-existent fields, create conflicting values, miss required fields or apply updates incorrectly. Once the plan passes, Claude applies it to the PDF and verifies the result.